**What fields are in the JSON when a Claude tunnel certificate lookup succeeds?**

*I'm writing a parser and want to know the keys before I make my first call.*

A 200 response from the Get Tunnel Certificate endpoint of the Claude Tunnels API (`GET /v1/tunnels/{tunnel_id}/certificates/{certificate_id}`) has seven fields. Here is an example with placeholder values:

```json
{
  "id": "id",
  "archived_at": "2019-12-27T18:11:19.117Z",
  "created_at": "2019-12-27T18:11:19.117Z",
  "expires_at": "2019-12-27T18:11:19.117Z",
  "fingerprint": "fingerprint",
  "tunnel_id": "tunnel_id",
  "type": "tunnel_certificate"
}
```

In this example, `archived_at`, `created_at` and `expires_at` hold timestamps, and `type` is `"tunnel_certificate"`. The Tunnels API is in research preview, requires the `anthropic-beta: mcp-tunnels-2026-06-22` header, and may change without a deprecation period, so your parser could need updates.